Kwame, an administrator at a consulting firm on Claude Enterprise, narrowed the model list for coding work from the admin console and expected it to cover every tool. Consultants using Cowork could still pick models he had left off.

He had set an `availableModels` list in Organization settings > Claude Code > Managed settings. That list also applies to Claude Code cloud sessions, but it doesn't reach Cowork or the unified Claude experience. To control which models are available in those two places, Kwame needs Organization settings > Models, which Primary Owners, Owners, and members whose custom role grants the Identity & Access permission can manage. His Claude Code list can stay for cloud sessions, while model availability for Cowork and the unified Claude experience is handled on the Models page.